A CI dashboard that Chen built checks on long builds through an MCP server once a second, a number he picked arbitrarily. He would like the server to set the pace and the loop to know when to stop.

SEP-1686 (Tasks), the Model Context Protocol proposal created 2025-10-20, sketches such a loop in non-normative TypeScript pseudocode written against the v1 SDKs:

```typescript
let task: Task;
do {
  task = await this.protocol.getTask(this.taskId);
  await onTaskStatus(task);
  await sleep(task.pollFrequency ?? DEFAULT_POLLING_INTERNAL);
} while (!task.isTerminal());

return await this.protocol.getTaskResult(this.taskId);
```

Each pass calls `getTask`, hands the task to the `onTaskStatus` listener, and sleeps for `pollFrequency`, the suggested polling interval in milliseconds, or a default when none is given. Once the task is terminal, `getTaskResult` fetches the outcome. The proposal is a historical record of the experimental tasks feature in the `2025-11-25` specification.